A developer at a fitness-class scheduling startup writes an install guide for Claude add-ons with the line "Claude checks each one automatically before it's added." When he goes to enable that check, the switch can't be turned on.

The line has to come out. His company uses Claude Enterprise with customer-managed encryption keys (CMEK), which encrypt the organization's data with its own key, and in a CMEK organization skill and plugin security scanning is off. Nobody can turn the setting on, and skills and plugins are installed without a scan. Claude Security, which is in beta, is also off regardless of the organization's settings, so it can't stand in.

The guide should say plainly that installs are unscanned, so any review of a skill or plugin is something his team arranges itself.